**If the machine is still down when the downtime record is emitted, the duration field is null and not 0, right? I'm tracing the handoff to the production report.**

Right. In the downtime record from the breakdown-diagnosis skill in Anthropic's Claude for Manufacturing plugin, an ongoing outage carries a null duration rather than zero. The record follows the contract `shared/contracts/downtime-record.md`, in exactly the shape that the `daily-production-report` skill consumes, with no transformation between them. The `safety_flagged` field, which marks a failure with a safety implication, travels with the record. Folding the diagnosis into the next production report's downtime log happens on the `daily-production-report` side of the handoff.